**I left the beta header off my webhook delete call to the Claude API, since I figured those headers just unlock optional extras. Is that fine?**

No, for this method the header is mandatory. The Claude API's Delete Organization Webhook Endpoint method, `DELETE /v1/organizations/webhooks/{webhook_endpoint_id}`, requires `anthropic-beta: webhooks-2026-10-07` on every request. Without it, the server answers `404`, the same response you would see if the API did not exist. In curl, add this option:

```bash
-H 'anthropic-beta: webhooks-2026-10-07'
```

Organization webhook endpoints are in beta. If you still get `404` with the header in place, Anthropic may not yet have turned the feature on for your organization, which produces the same status.